The ServiceNow connector for Claude, according to its Claude marketplace listing, runs governed workflows and actions that cross departments. The areas named are IT, HR, Customer Service, Security and Risk, with "and more" indicating that the list is not exhaustive. The listing also states that this work respects the user's existing ServiceNow permissions and security controls.